Making an element of a Slack GIF appear gradually means raising an alpha value from 0 to 1 across the frames, and making it vanish means lowering alpha from 1 to 0. The value can be applied to the alpha channel of an RGBA image, or passed as the third argument of PIL's `Image.blend(image1, image2, alpha)`. These two options form the fade in/out concept of the slack-gif-creator skill, published in Anthropic's anthropics/skills repository.